A chess coaching app on Claude Mythos 5.1 sends a tournament's games to an engine for deep analysis. While the engine thinks, the player asks about an opening, Claude replies, and its turn ends. The app's cleanup code takes that as the close of business and discards the analysis job.

That cleanup is mistaken under async tools on the Claude Messages API. The app answered the engine call with a `tool_result` block marked `status: "running"`, which left it open. Claude ending its turn, here to answer the player, doesn't close it. Neither does Claude calling the wait tool, the application-declared tool it uses when nothing remains to do or say until a result arrives.

The call runs until its outcome arrives in a later message. The app should keep the job and, when the engine finishes, send a `tool_result` block without `status: "running"`.